A stop reason naming an exceeded model context window joined the API coverage of Anthropic's command-line tool on 2026-07-23. It shipped in `ant` CLI 1.20.0, one day after version 1.19.0 and one day before version 1.21.0. Code that checks for this stop reason compares against the exact value:

```
model_context_window_exceeded
```